**The shape of a Claude API program in Rust**

Anthropic's Rust SDK is distributed as the `anthropic` crate. A minimal program pairs it with Tokio, an async runtime, because the request is awaited inside an async `main` function. Setup takes three lines:

```bash
cargo new claude-quickstart && cd claude-quickstart
cargo add anthropic
cargo add tokio --features macros,rt-multi-thread
```

The following code replaces the contents of `src/main.rs`:

```rust
use anthropic::{
    Client,
    types::messages::{MessageCreateParams, MessageParam, Model},
};

#[tokio::main]
async fn main() -> anthropic::Result<()> {
    let client = Client::from_env()?;

    let question = MessageParam::user(
        "What should I search for to find the latest developments in renewable energy?",
    );
    let params = MessageCreateParams::builder()
        .model(Model::ClaudeOpus5_6)
        .max_tokens(1000)
        .messages([question])
        .build();
    let message = client.messages().create(params).await?;

    println!("{}", message.text());
    Ok(())
}
```

`Client` is imported from the crate root, while the Messages API types come from `types::messages`. The function is marked `#[tokio::main]` and returns `anthropic::Result<()>`, which lets both fallible steps use the `?` operator: creating the client with `Client::from_env()?` and sending the request with `.await?`.

`MessageParam::user` wraps the question as a user message. The builder then takes the model `Model::ClaudeOpus5_6`, a limit of 1000 through `max_tokens`, and an array of messages, before `build()` produces the parameters for `client.messages().create`.

Reading the answer takes a single call, `message.text()`. The equivalent starter programs in Java, PHP and Ruby instead iterate over the response's content blocks and select the ones that hold text. To compile and execute the Rust program, enter `cargo run`.